# Field index: input, method and output for six research uses of Claude

Anthropic lists six example uses for its Claude Team plan for scientists, a limited-availability program that gives scientists at academic and nonprofit research institutions Claude at a discounted rate to start. The descriptions below are Anthropic's.

**Astronomy.** The input is observations from different space telescopes. They are combined and calibrated, gaps are filled with statistical techniques, and the output is a full-sky map in ultraviolet.

**Biology.** Raw feature counts from molecular datasets such as scRNA, WGS, ATAC and MS-Spec are carried through to biologically resolved results.

**Synthetic chemistry.** Retrosynthesis, the planning of a route backward from a target, begins with a drawn structure or a SMILES text string. Routes are reviewed for protecting-group strategy, selectivity and step order, and the output is a path from in-stock materials.

**Quantum computing.** Claude takes fault-tolerant quantum circuits, rewrites them and verifies the changes. Anthropic says that work which once took specialists months per circuit can run largely on its own.

**Computational hypothesis testing.** Numerical experiments are run, their results are compared with theoretical predictions, and publication-ready figures are generated.

**Materials science.** The starting point is a set of target properties, from which candidate structures are derived. First-principles simulations validate the candidates, and a final screen checks which of them can be synthesized.

Two of the six, synthetic chemistry and materials science, reason backward from a goal: one from a target molecule to a route, the other from desired properties to a structure.